**Can `pause_turn` hide a call to my own function?**

*Paranoid question before I ship. If a Claude API response says `pause_turn`, should I still scan it for calls to my tools, in case a web fetch and my function were both left hanging?*

That combination doesn't occur. While a client `tool_use` block (a request for your code to run a tool) awaits an answer, the stop reason is never `pause_turn`.

When Claude stops so that you can run your tools, `stop_reason` is `tool_use`. This stays true when the same response also contains a `server_tool_use` block, such as a `web_fetch` call, that the API has not run yet. The unrun server call doesn't change the stop reason, so your "fetch plus my function" case always arrives as `tool_use` and needs `tool_result` blocks from you.